Before installing anything, Devendra, a freelance architect, likes to see the full inventory: what outside service a tool talks to and what it can actually do. He is looking at the Bondery plugin for Claude, a personal relationship manager, and wants that list.

The marketplace listing answers under "What's included." First comes a connection named Bondery, which connects to api.usebondery.com. Then come six skills. The catch-up skill briefs the user on one person, and get-to-know researches someone before a meeting. The onboarding skill introduces Bondery, while reach-out shows who to contact this week. Finally, remember saves a person, conversation or note, and share-person emails a contact card. Devendra therefore has one connection and six skills to weigh: catch-up, get-to-know, onboarding, reach-out, remember and share-person.